`CreateFile`, `GetFile`, `ListFiles` and `DeleteFile` are the IAM actions for files on Claude Platform on AWS. `CreateFile` authorizes `POST /v1/files`, `ListFiles` authorizes `GET /v1/files`, and `DeleteFile` authorizes `DELETE /v1/files/{id}`. `GetFile` spans two routes, `GET /v1/files/{id}` for metadata and `GET /v1/files/{id}/content` for the content. As a result, read-only access is enough to download the bytes of a file.